An operations lead at an asset manager has watched the firm's developers hand real work to an AI tool. Her own team writes no code and spends its days in documents and data. She wonders whether anything comparable exists for them.

Anthropic points to Claude Cowork. In its guide "Claude for the financial industry," the company describes three products and what each has changed. Claude has changed how teams get answers. Claude Code has transformed how engineers build software. Claude Cowork, Anthropic says, has brought "that same execution power to analysts and operators whose work revolves around documents and data."

Her team matches the last description, since they are operators and their material is documents and data. The guide lists Claude Cowork as the product for project-level work across files and apps, while it assigns Claude Code to quantitative and engineering teams. These characterizations are Anthropic's own.